**Test plan: a trivia bot switching from Claude Opus 4.5 to Claude Sonnet 5.6**

The old Python SDK build ended `messages` with a prefill, the `assistant` text `The answer is (`, and set `max_tokens` to `1`. Claude Sonnet 5.6 (`claude-sonnet-5-6`) returns a 400 error for a prefill. These checks confirm that the migration is complete.

**Check 1: last message.** Assert that the model ID has changed and that the final role in `messages` is `user`. Every alternative to a prefill starts there, whether it uses structured outputs for schema-following JSON, a format description in the system prompt, or a system prompt request for a direct answer.

**Check 2: instruction.** Assert that the `system` field asks for only the answer's letter, and that the code validates the returned text.

**Check 3: token limit.** Fail the build if `max_tokens` is still `1`. It must fit the entire response. On models where thinking is always on, such as Claude Sonnet 5.6, or on by default, thinking tokens count toward it.

**Check 4: block order.** Feed the parser a response whose `text` block follows a `thinking` block. Old fixtures never cover this case: on Claude 4.5 and earlier models, a prefilled request with `thinking.type` set to `enabled` raises no error, yet the API treats thinking as off and returns no `thinking` block. The parser should select by type:

```python
answer = next(block.text for block in message.content if block.type == "text")
```

**Check 5: no joining.** Search the codebase for the string `The answer is (`. The letter from the `text` block must be used as it is, without the former prefill attached.